**Doesn't Claude need a screenshot to find a link's position before it can click it?**

Not with the browser use tool (`browser_toolset_20260801`) in the Claude API. Its `read_page` member tool, called for example with the input `{"filter": "interactive"}`, produces a text result in which every element carries a reference, a short label like `ref_2`. A result returned by your application might read:

```text
link "Documentation" [ref_1]
link "Getting started" [ref_2]
textbox "Search docs" [ref_3]
button "Search" [ref_4]
link "Pricing" [ref_5]
```

Claude can act on those references. On its next turn it can click `ref_2` to open the getting-started page, without first locating that link in a screenshot. Screenshots and viewport coordinates remain available as another way to work with a page.